A business development rep remembers only part of a company's name from a conference badge, and the account may well belong to a colleague's territory.

The account-research skill of the Common Room plugin tells Claude to find the account's Organization record by domain (`companyWebsite`) or by name (`companyName`). The search runs across the whole workspace, not just the rep's own segments, called "My Segments". If the Organization turns up outside My Segments, Claude says so.

Matching happens in order. Claude tries an exact match first. When that returns nothing, it tries a partial match, and it must confirm the result with the rep before proceeding. With her half-remembered name, she would be asked whether the partial match is the company she meant before any research continues.